**Our Keycloak naming convention prefixes everything. Can client scopes for MCP follow it?**

*We'd normally write something like `agents-` in front of each object's name.*

Leave the prefix off these. In a realm for self-hosted Claude Managed Agents, the client scope for an MCP server scope is named with that scope's name, so the MCP server dictates it. On the client scope's **Settings** tab, turn on **Include in token scope** as well.

Ask the MCP server's owner for the exact scope names before you begin, and get the server's exact URL in the same message. You'll need the URL on the **Mappers** tab, where each client scope's **Audience** mapper carries it in **Included Custom Audience**.